**Q: I'm writing onboarding notes for customers who only want ZDR. Should I tell them to skip the Enterprise Frontier Safeguards form, since they don't need that program?**

A: Tell them the opposite. An end customer applying to Anthropic for zero data retention (ZDR) on Claude Platform fills in the Enterprise Frontier Safeguards application, even when ZDR is all they need. In your notes, point them to the Verification Portal (portal.anthropic.com), which they reach from the enrollment link you send, and have them look under **Programs** for the Enterprise Frontier Safeguards application.